An academic publisher's assistant typesets manuscripts by launching an external compiler, which starts helper processes of its own. A malformed manuscript sometimes makes the compiler hang forever. After the assistant exits, orphaned helpers keep using the server's CPU.

The assistant runs typesetting through async tools on the Claude Messages API, where the application does slow work in the background and sends the final result later. Two changes apply. First, slow work should have a time limit, so that every call ends. Second, the cleanup code that runs when the loop stops must still be able to stop that work, child processes included.

Anthropic's Python tutorial stops its stand-in tool, which only sleeps for 10 seconds, with these lines, where `stop` and `executor` are the program's own objects:

```python
stop.set()
executor.shutdown(wait=False, cancel_futures=True)
```

After swapping in the real compiler, the developer should check that the cleanup reaches both the compiler and the processes it started.